Mei wants to try her team's code-review agent with different instructions for a single afternoon. Her habit has been to edit the shared agent, run the trial and edit it back, which once left colleagues with her experimental wording.

Managed Agents in the Claude API (beta) offers per-session overrides for this. In `POST /v1/sessions`, she passes `agent` as an object with `type: "agent_with_overrides"`, the agent's `id`, and any of `model`, `system`, `tools`, `skills` or `mcp_servers`. An optional `version` selects a specific agent version, and omitting it uses the latest.

```json
{
  "agent": {
    "type": "agent_with_overrides",
    "id": "AGENT_ID",
    "version": 3,
    "system": "Comment only on test coverage."
  },
  "environment_id": "ENVIRONMENT_ID"
}
```

Each field she provides replaces the agent's value for her own use. The saved agent resource is unchanged, so there is nothing to revert afterwards.